Each run of `ant auth print-credentials` begins with a check of the Claude API access token that the `ant` CLI stored at sign-in. A token that has expired, or is about to expire, gets renewed first.

```bash
ant auth print-credentials --access-token
```

Renewal can fail, and the command then shows a warning that it couldn't renew the token. In that case, repeat the sign-in:

```bash
ant auth login
```